**Q: How does Claude Code know which command to run when I ask it to install my project's dependencies?**

It looks at the project first. Claude Code has no dedicated "Install Dependencies" tool, so it does the job in two stages with its generic tools. It begins by reading project files to understand the configuration. It then uses `bash`, its tool for running commands, to execute the appropriate installation commands. Claude Academy's course on Claude with Google Cloud's Vertex AI offers this as an example of why agents benefit from reasonably abstract tools: general abilities such as reading files and running commands can be combined to complete a task that has no purpose-built tool.